Self-hosted workers for Managed Agents are written by the developer on Claude Models on Google Cloud (Anthropic managed). The pre-built workers don't apply on this platform, and neither do the usual steps for environment keys; the `ant` CLI's `ant beta:worker` command isn't supported here either. A second gap concerns connectivity: MCP tunnels aren't available. Managed Agents otherwise works on the platform through its Google Cloud SDK client, which is in beta.